Agent IDs and session IDs in Claude Managed Agents (beta) each have their own prefix. An agent's ID starts with `agent_`, and the Python SDK returns it as `agent.id` from `client.beta.agents.create`. A session's ID starts with `sesn_`, and it is the value passed to the session event calls such as `client.beta.sessions.events.send`.

```python
session_id = "sesn_..."  # Replace with the session's ID
```